**How do I dispatch on tool names in an async loop, and what belongs in the fallback branch?**

Match on `call.name` and give every call in the response a first result. Anthropic's Python tutorial for async tools on the Claude Messages API, where slow calls run in the background, has cases for `run_tests`, `list_packages` and `wait`. Its fallback returns a failed result that names the tool:

```python
for call in calls:
    match call.name:
        # cases for "run_tests", "list_packages" and "wait" come first
        case _:
            first_results.append(
                {
                    "type": "tool_result",
                    "tool_use_id": call.id,
                    "content": f"Unknown tool: {call.name}",
                    "status": "failed",
                }
            )
```

The fallback doesn't raise an exception or ignore the block. The unrecognized call is answered under its own `call.id` with `"status": "failed"`, so it has a result like every other call when the response is stored.